**Audit time. Could someone paste a Python snippet that dumps the ID and name of each Claude Tag Bundle we own?**

This prints one line per Bundle, the named sets of access that Claude uses in Slack:

```python
client = anthropic.Anthropic()

bundles = client.beta.organization.claude_tag.bundles.list()

for bundle in bundles:
    print(f"{bundle.id}: {bundle.display_name}")
```

Every ID starts with `capp_`, so a line looks like `capp_011CZkZjLP1cWxj5EtMmdgbq: Support tools`. The response is paginated, but the loop fetches more pages automatically as needed. Results arrive newest first. Run it with an Enterprise Admin API key in `ANTHROPIC_API_KEY` that has `read:claude_tag`. The Claude Tag API is a beta for Claude Enterprise organizations only.